**Code review: a voice prototype built on Claude and ElevenLabs (Python)**

The change streams a reply from `claude-haiku-5-5` with the `anthropic` SDK and speaks each finished sentence with the `elevenlabs` SDK, following the Claude Cookbook notebook "Low latency voice assistant with ElevenLabs". The author wants to turn it into a live assistant.

```python
# Claude request uses:
messages=[{"role": "user", "content": transcription.text}]

# For each complete sentence:
audio_gen = elevenlabs_client.text_to_speech.stream(
    voice_id=VOICE_ID,
    output_format="mp3_44100_128",
    text=complete_sentence,
    model_id="eleven_turbo_v2_5",
)
sentence_audio = io.BytesIO()
for chunk in audio_gen:
    sentence_audio.write(chunk)
audio_chunks.append(sentence_audio.getvalue())

# After the reply:
combined_pcm = b"".join(audio_chunks)
```

**Text-to-speech call: correct.** The four arguments match the notebook, which pairs `eleven_turbo_v2_5` with `mp3_44100_128` and labels that output as the free tier format.

**Audio collection: correct for the notebook pattern.** Every sentence gets its own in-memory `io.BytesIO()` buffer, `getvalue()` extracts the bytes into `audio_chunks`, and `b"".join(audio_chunks)` produces one clip to play.

**Conversation state: missing.** The `messages` list contains only the latest transcription. A production assistant keeps the history across turns, because Claude needs it in order to reference what was said before.

**Input and formats: missing.** Nothing here records a person. Live use needs real-time microphone capture with audio formats and sample rates handled properly. It also needs conversion between formats such as PCM and WAV that avoids artifacts from encoding.

**Suggested next step.** Before writing those parts, try the Cookbook's complete ElevenLabs and Claude assistant, which already includes microphone recording and conversation history. It starts with `python stream_voice_assistant_websocket.py`.